**Troubleshooting reference: status codes in Zoom user and meeting provisioning**

A provisioning chain creates a Zoom user with `POST /users` and then a meeting with `POST /users/{userId}/meetings`. The "User and Meeting Creation Chain" guide in the partner-built Zoom plugin (anthropics/knowledge-work-plugins on GitHub) lists five common errors for this chain, each with a cause and a solution.

| Response | Cause, according to the guide | What to do |
|---|---|---|
| 400 Bad Request | The user data is invalid | Check the email format and the required fields |
| 404 Not Found | The user is not active or is not found | Wait for activation or verify the user ID |
| 409 Conflict | The user's email already exists | Use the existing user or a different email |
| 429 Rate Limit | Too many requests were sent | Implement backoff and batch operations |
| 201 but pending | The user still needs to activate | Use `autoCreate` or wait for activation |

Two of these point at the data that was submitted. A 400 calls for correcting that data, while a 409 calls for a choice between continuing with the user who already has that email and supplying another address.

Two others can come from activation, the step that makes a new user's status "active". A creation request can return 201 while the user remains pending, and a 404 can mean that the user is not yet active. Waiting addresses both cases. The `autoCreate` action, which creates a pre-activated user, is the guide's other solution for the pending case. A 404 can also mean that the user was not found, which is why the ID should be verified.

The 429 concerns request volume. For rate limits, the guide's best practices specify that the backoff should be exponential.